**Q: Where does Claude Desktop keep its data on Windows? Did the folder move?**

It changed in v5.1231.0 (2026-11-10), when Claude Desktop on Windows switched to keeping its data here:

```
%LOCALAPPDATA%\Claude-Data
```

Under that change, new installs start in that folder on Windows 10 21H2 or later and on Windows Server 2022, as on Windows 11. Existing data moves there on Windows 10 21H2 or later. Two kinds of installation were left unchanged by the release: the Microsoft Store version and third-party deployments. If you use either of those, v5.1231.0 did not change where your data is kept.